The maintainer of an open-source networking library reads that Anthropic has a model aimed at helping defenders, and hopes to use it in the project's patch review bot. He looks for a way to switch it on himself.

The model is Claude Mythos Preview. Anthropic announced it on April 7, 2026 as part of Project Glasswing, and made it available as a research preview for defensive cybersecurity work. The preview was gated, and access was invitation-only.

Reviewing patches for weaknesses is defensive work, but a matching purpose did not by itself open the preview: an invitation was the condition for access. Unless the project has one, the maintainer should plan the review bot around a Claude model that his account can already call. Project Glasswing is described at https://anthropic.com/glasswing.